A subject shaped like `wimse://identity.anthropic.com/org/<your organization ID>/agent/<agent ID>` identifies both an organization and one of its agents. It appears in a JSON Web Token (JWT) that carries Anthropic's signature, names the destination system as its audience, and expires 10 minutes after it's issued. That JWT is the identity token Claude presents to your systems through Federated agent access in Claude Tag.